Acquisition and retention campaigns are judged on different measurables, so a review by the Claude Commerce Agents merchant agent places them next to each other with their own measurables instead of ordering them by a single number. Only campaigns returned by `get_campaign_performance` are reviewed; for any other send, Claude is to say it is not visible to this flow. The figures appear through `present_metrics`. These instructions belong to the `marketing-campaigns` skill.